`domains` and `maxUses` are the optional arguments of the `.webSearch` and `.webFetch` server tools (tools that Anthropic's infrastructure runs) in Claude for Foundation Models, a beta Swift package for Apple's OS 27 betas. The `domains` filter takes one of two forms, `.allowing([...])` or `.blocking([...])`. Either argument can be omitted, as in this model, which sets `maxUses` and no filter:

```swift
ClaudeLanguageModel(name: .sonnet5, auth: auth, serverTools: [.webSearch(maxUses: 5)])
```